**Why the token breakdown matters for costs and rate limits**

The token breakdown on the Claude API consists of `cache_read_input_tokens` (cache reads), `cache_creation_input_tokens` (cache writes) and `input_tokens` (tokens after the last cache breakpoint). Reading all three is important for understanding costs and rate limits alike. The reason is that effective prompt caching typically makes `input_tokens` much smaller than the total input sent; one request can show 50 there while processing 100,050 tokens overall.